To see which custom roles are attached to each group in a Claude Enterprise (claude.ai) organization, read the groups through the Admin API. The same resource, named `rbac_groups` and exclusive to Claude Enterprise, also handles creating, renaming and deleting groups. The methods map to actions like this:

```
GET    /v1/organizations/rbac_groups                  list
POST   /v1/organizations/rbac_groups                  create
GET    /v1/organizations/rbac_groups/{rbac_group_id}  read
POST   /v1/organizations/rbac_groups/{rbac_group_id}  rename
DELETE /v1/organizations/rbac_groups/{rbac_group_id}  delete
```